Hours into a migration of a school's timetable software, Owen needs to shrink his Claude Code conversation. He hesitates, afraid that condensing it will undo the edits on disk or throw away an exact error message from earlier.

Neither happens with the summarize actions in Claude Code's rewind menu. He opens the menu with `/rewind`, selects a prompt, and chooses **Summarize from here** (compress from that point forward) or **Summarize up to here** (compress what came before it).

Summarizing doesn't change files on disk, so the migration work stays exactly as it is. The original messages also stay in the session transcript, which means Claude can still reference the details. In the conversation, a **Summarized conversation** marker shows where the compressed messages were.